**Q: Just want to sanity-check a deployment from my terminal before writing any code. What's the curl command?**

For the Claude API at `api.anthropic.com`, set `DEPLOYMENT_ID` to the deployment's unique identifier and `ANTHROPIC_API_KEY` to your API key, then run:

```bash
curl https://api.anthropic.com/v1/deployments/$DEPLOYMENT_ID \
    -H 'anthropic-version: 2026-10-21' \
    -H 'anthropic-beta: managed-agents-2026-04-01' \
    -H "Authorization: Bearer $ANTHROPIC_API_KEY"
```

This calls Get Deployment, an endpoint of the Managed Agents beta, and the `managed-agents-2026-04-01` value is that beta's header. The key travels as a bearer token in the `Authorization` header. What comes back is the deployment, a configured instance of an agent, as a `BetaManagedAgentsDeployment` object in JSON. Claude Platform on AWS and Google Cloud (Anthropic managed) use different URLs and different authentication for the same lookup.